**Removing a route from a Helm-installed tunnel so that it stays removed**

To take a route out of a Claude Enterprise MCP tunnel managed by Helm, delete it from `values.yaml` and hand Helm the whole file. With `--reuse-values`, the deleted route can be kept. The command that deploys the edit is `helm upgrade`, pinned to the recorded chart version and digest:

```bash
helm upgrade mcp-tunnel \
  oci://us-docker.pkg.dev/anthropic-public-registry/charts/tunnel:<chart-version>@<chart-digest> \
  -n mcp-tunnel \
  -f values.yaml
```

Swap in the install's own name if it isn't `mcp-tunnel`.